**I'm new to this. If I ask Claude Desktop on 3P to mock up a wireframe or a presentation, I assume I have to export it to another tool before I can change anything. Right?**

No, you can make changes where the result appears. With Design and Slides, Anthropic's features for making designs and slide decks in Claude Desktop on third-party (3P), you ask Claude for a slide deck or for a design such as a wireframe. The result comes back as an artifact, and you edit it right in that artifact. This assumes an admin at your organization has turned on Artifacts, and then Design, Slides, or both, in the Enterprise Admin Console.